Sofia reviews a colleague's pull request for a recipe-planning server. The code puts one hard-coded sharing label on every reply, whether it is the common catalog of prompt templates or one cook's saved meal plan. She wants a rule for deciding case by case.

The Model Context Protocol (MCP) specification, version 2026-07-28, supplies it: server implementors should ensure that `cacheScope`, the field that controls who may cache a response, correctly reflects the intended visibility of the primitive (the tool, prompt or resource). The value `"public"` suits lists of tools, prompts and resource templates that are identical for all users. The value `"private"` suits `resources/read` results that depend on the authenticated user and filtered lists that vary per user. Sofia asks for `"public"` on `prompts/list` and `"private"` on meal plan reads. Per-primitive access controls are still required in addition.